**Q: My Claude Code mod registers `/gallery` fine. Now how do I get a panel to pop up when someone types it?**

Handle the `command.run` event, filter it to your command, and call `$.ui.open` to open a pane. A pane is a sidebar beside the transcript in a wide fullscreen terminal, or a framed region above the prompt otherwise. Put this inside `register(on)`:

```javascript
on('command.run', { command: 'gallery' }, async ($) => {
  await $.ui.open({ id: 'gallery', focus: true, closeOnEscape: true })
  return {}
})
```

The second argument, `{ command: 'gallery' }`, limits the handler to that command, and the handler finishes by returning an empty object. Keep track of the `id` you pass, because the `ui.render` handler that draws the pane's content compares it with `e.requestId`.